**Q: I heard structured outputs are unavailable with CMEK on Claude Fable 5.1. Surely Claude Fable 5.2 lifted that, at least for strict tools?**

It didn't. In an organization that uses customer-managed encryption keys (CMEK), structured outputs are unavailable for Claude Fable 5.2 and Claude Mythos 5.2, the same as for Claude Fable 5.1. The limitation covers both halves of the feature: strict tool use and JSON outputs.

If you send requests from such an organization, look for these two settings and remove them:

```text
strict: true
output_config.format
```

With those gone, checking the result becomes your application's job, so validate the model's output in your own code before using it. This restriction is tied to organizations with CMEK.